In the Claude marketplace plugin Meta Ads Skills - Automations.app, meta-ads-campaign-planning is the skill that plans a Meta Ads Manager campaign across Facebook and Instagram. The plan is aligned to one objective, a conversion location, and a measurable business outcome. Automations.app made the plugin, which holds twelve skills for cross-platform Meta advertising.